**Why `../notes.txt` gets no link**

If a record in an eval run points at `../notes.txt`, at an absolute location, at a web address or at a symlink, a hand-built page in the `claude-api` skill's eval and hillclimb workflow does not read it, inline it or link to it. Only regular files qualify, and they have to resolve within the flow directory (for an inputs review page, within the folder that supplied the inputs). The reason is that paths taken from the data, including ids and `ref` values, are themselves data.